When Claude needs to know how a team grades incidents, which person declares one, or how frequently status updates are sent, the claude-tag-oncall plugin has a fixed place for those answers: the team's section of the oncall memory, the shared notes reused across channels. That section also records what each severity level means for this particular team. The skill that captures these details and saves them there is `oncall-init`.